To check whether helper agents suit her photo-printing service's codebase, a developer wants a trial shaped like Anthropic's own. The helper setup is built into Claude Managed Agents as multiagent orchestration, and Anthropic's subagent measurement used it directly.

That measurement ran from October 21 to 23, 2026, on the `multiagent_20261001` type. One predefined agent served as the subagent, and both inline agents and dynamic workflows were turned off. Claude Opus 5.5 was the orchestrator and Claude Haiku 5.5 the subagent model, both at `medium` effort.

The workload was 134 repository coding tasks. Every task received five attempts in each of three runs, and tests the agent cannot see graded each attempt pass or fail. A comparable trial keeps its grading tests hidden from the agent and repeats each task. The results describe the configuration with those two features off.